**Q: Zoom Virtual Agent web SDK is loaded. When do I call show?**

Call it inside a handler for the `zoomCampaignSdk:ready` event. The Campaign-First Pattern in the Zoom plugin, a partner-built Claude plugin in the anthropics/knowledge-work-plugins repository on GitHub, registers a listener on `window` and places the call there:

```javascript
window.addEventListener('zoomCampaignSdk:ready', () => {
  window.zoomCampaignSdk.show();
});
```

The method belongs to the `window.zoomCampaignSdk` object, and the example calls it with no arguments. It is the first statement in the handler, so in this pattern `show()` runs only after the ready event has fired. The listener itself sits in a script block placed after the tag that loads `zcc-sdk.js`.